Every time Lena, an operations coordinator, starts a task in Claude Cowork that updates tickets, she has to approve the update tool again. "Allow for all tasks" is grayed out. Her Enterprise administrator has already set both the organization-wide tool policy and all of her custom roles to "Always allow."

Claude Cowork has its own gate for connector tools that can write. It is a separate organization setting named Allow "Always allow" for connector tools, and it is off by default. Custom role grants can't override it.

While the setting is off, write-capable tools still work in Cowork, but members approve them per task, however permissive the policy and the role grants are. Further edits to Lena's role won't change anything. The per-task approvals continue until the organization turns that setting on.